# Pushed authorization requests in Sign in with Claude

Sign in with Claude, a Beta Service whose endpoints and parameters can change, starts each sign-in by sending the browser to `auth.claude.com` with a set of authorization values. A pushed authorization request (PAR) is the option for keeping those values out of the browser. The back end delivers them straight to `auth.claude.com`, authenticating with its client assertion, which is a short-lived JSON Web Token issued by your identity provider. The reply contains a short-lived `request_uri`. From then on the browser carries two things: your client ID and that `request_uri`.

The request is a POST with a JSON body to `https://auth.claude.com/v1/oauth/par`. The body has these fields:

- `response_type`, set to `"code"`
- `client_id` and `redirect_uri`
- `scope`, such as `"openid email"`
- `state` and `nonce`
- `code_challenge`, with `code_challenge_method` set to `"S256"`
- `client_assertion_type` and `client_assertion`

The last line of that list depends on the client type. A public client has no client assertion, so it sends neither `client_assertion_type` nor `client_assertion`.

When the push succeeds, the status is HTTP 201 and the body looks like this:

```json
{
  "request_uri": "urn:ietf:params:oauth:request_uri:EXAMPLE",
  "expires_in": 600
}
```

The `expires_in` value gives the lifetime of the `request_uri`, which is 600 seconds. No SDK covers `auth.claude.com`, so an application makes this call over plain HTTP, for example with `httpx` in Python.